**How do I take a tool away from Claude Sonnet 5.5 halfway through a conversation? Delete it from `tools`?**

Don't delete it. On Claude API models with preserved thinking, including Sonnet 5.5, every `thinking` block's `signature` records the set of `tools`. Removing an entry changes that set, so the blocks stop matching. When the check is enforced, the default result is a 400 error, or the reasoning is lost if you opted into `drop_block`. Withdraw the tool with a `tool_removal` and leave its entry in `tools`. Adding works the same way through `tool_addition`. These are the append-only forms of a mid-conversation tool change, and they keep the earlier thinking valid.